`/linear-webhook` and `/managed-agents/webhook` are the two endpoints on the bridge, the service that connects Linear to Claude Managed Agents in the anthropics/claude-quickstarts Linear example. Linear calls `/linear-webhook` on an @mention or an assignment, sending `agentSession.id`, `organizationId` and issue context. Anthropic calls `/managed-agents/webhook` when a session goes idle, sending only the session ID. Neither payload includes a callback URL, and neither includes the agent's output. The setup guide describes both as signals with IDs.